A university's course-catalog service, written in Java, uses Claude to tidy up syllabus descriptions. The IT office is consolidating spending on AWS, and the developer expects to swap in some new AWS-named client class throughout the code.

For Claude Platform on AWS, which Anthropic operates through AWS infrastructure, Java keeps the `AnthropicOkHttpClient` builder and gives it a different backend, an object that points the client at the AWS service:

```java
import com.anthropic.aws.backends.AwsBackend;

var client = AnthropicOkHttpClient.builder()
    .backend(AwsBackend.fromEnv())
    .build();
```

`AwsBackend` requires an extra artifact, `com.anthropic:anthropic-java-aws`. It is added beside `anthropic-java`, not in place of it, and the two must be at the same version, so upgrading one means upgrading the other.

The service's environment needs `AWS_REGION` and `ANTHROPIC_AWS_WORKSPACE_ID`, since neither has a default fallback. The catalog's existing calls then continue unchanged, with bare model IDs such as `claude-sonnet-5-6`.